**`--cloud "$SESSION_ID"` for a follow-up turn**

`claude -p` with `--cloud` and a session ID posts a new message to an existing Claude Code cloud session and exits. The example bash test for self-hosted environments, which are in public beta on Team and Enterprise plans, uses it for the second turn and then checks the `ok` field of the JSON response:

```bash
followup_json=$(claude -p "$TURN2" --cloud "$SESSION_ID" --output-format json < /dev/null)
jq -e '.ok == true' <<<"$followup_json" >/dev/null
```

Here `TURN2` is the follow-up prompt and `SESSION_ID` is the ID captured when the session was created.